Readers of a comic-book app describe a tug of war: opening the tablet logs out the phone, and opening the phone logs out the tablet. Each installation holds its own tokens and, whenever renewal fails, jumps straight to the Claude login screen on launch.

This follows from how Sign in with Claude (beta) works. A user has at most one sign-in connection with an app, and a new sign-in with offline access ends the earlier tokens. The tablet's automatic sign-in replaces the phone's refresh token, the phone's next refresh gets `invalid_grant`, and its own automatic sign-in returns the favor.

An app that stores tokens separately on each device should leave the new offline-access sign-in to the user. After `invalid_grant`, the comic app shows the reader as signed out and waits for them to tap a sign-in button, ideally labeled to say that it signs out their other devices.